Constraining with examples is a prompting technique for making Claude's output more consistent. The developer writes a sample of the output they want and places it in the prompt, and Claude shapes its answer to match. The sample can be a filled-in or placeholder structure, such as an XML block for a competitor profile. When the goal is JSON that follows a schema, structured outputs on Claude Platform is the feature to use instead, unless more flexibility is needed than a schema allows.